`claude_data_certified_queries_plugin_id` is a string setting that the Compliance API returns from `GET /v1/compliance/organizations/{organization_id}/settings`. Its value is the ID of the plugin chosen to store the organization's Claude Data certified queries. The ID is still returned when certified queries are turned off, and also when the plugin has been deleted. The value is null in two cases: no plugin is chosen, or the chosen plugin's ID was not recorded.